Many Model Context Protocol (MCP) working groups set up under the earlier Steering and Community Working Group (CWG) models went stale after creation and no longer served a real purpose. Closing such a group is easier when someone speaks for it, because a moderator can then retire it once everyone is in agreement. For that reason each group was given facilitators (an informal role) and, optionally, maintainers, while community moderators received the right to retire groups. This path for retiring stale groups was set out in SEP-1302 (created 2025-08-05, status Final).